**Q: Once I have a file entry from a Zoom `recording.completed` event, how do I fetch the actual recording?**

Send a GET request to the file's `download_url`. The Recording Download Pipeline examples in the Zoom plugin (anthropics/knowledge-work-plugins) do this with the axios HTTP library, adding an `Authorization` header that carries a bearer access token and setting `responseType: 'stream'` so that the response body arrives as a stream:

```javascript
const response = await axios({
  method: 'GET',
  url: file.download_url,
  headers: { 'Authorization': `Bearer ${accessToken}` },
  responseType: 'stream'
});
```

Besides `download_url`, each file object carries `file_type`, `file_extension` and `recording_start`. The examples use those fields to build the storage path, choose a content type and attach metadata.